**Worked example: a stalled parcel and an open return in AfterShip Post-Purchase**

Suppose an operations employee has connected AfterShip data to Claude through the AfterShip Post-Purchase plugin and has two jobs. The pairing of tools with steps below follows the tool names in the plugin's Claude marketplace listing.

*Job one: a parcel has stalled.* The employee asks Claude to find the shipment. The names that fit a lookup are `list_shipments` and `get_shipment`, and the plugin also provides `list_tracking_filter_options` and `get_field_options`. Three actions are then available, according to the listing: correcting the shipment record, retracking the stalled parcel, or marking a final delivery status. They line up with `update_shipment`, `retrack_shipment` and `mark_shipment_status`. The employee chooses a retrack and confirms it, since the listing says that Claude acts "with your confirmation."

*Job two: a return is waiting.* Here `list_returns` and `get_return` match the lookup, while `get_return_workflow` and `list_return_workflow` are the two tools named for return workflows. The listing describes moving a return through three stages, and each has a matching tool name:

1. Approval: `approve_return`, with `reject_return` as the opposite choice.
2. Receiving: `receive_return_items`.
3. Resolution: `resolve_return`.

The plugin also offers `add_return_comment`. Moving the return forward needs the employee's confirmation, as the retrack did.

One limit holds for both jobs. The listing states that these actions always stay within the user's organization and the user's own AfterShip role, so the employee's role sets the scope of what Claude changes.